`github_token` is an input of the Claude Code GitHub Action (anthropics/claude-code-action) that supplies a token for Claude to operate with. It is the alternative for people who do not wish to use the Claude GitHub app, which is the action's default form of GitHub authentication and which requires an OIDC token, and therefore the `id-token: write` workflow permission, in order to function.